A data analyst named Tomás has inherited a project from a teammate who left. All he has is an ID in a config file. He wants to look at how that workspace is set up and then change one of its settings.

The beta Environments API of the Claude platform handles both steps at the address of the single environment:

```
GET  /v1/environments/{environment_id}
POST /v1/environments/{environment_id}
```

Tomás replaces `{environment_id}` with the ID from the file. The `GET` call, Get Environment, retrieves that specific environment. The `POST` call to the same path, Update Environment, updates the existing environment's configuration. Updating is a `POST` that includes the ID, which sets it apart from `POST /v1/environments` without an ID, the call that creates a new environment.